**Q: We have Managed Agents code in Python and in Java, both written when every built-in tool used the same config type. Do both need rewriting?**

Probably only the Java side. The `configs` array on `agent_toolset_20260401`, which holds per-tool overrides in Claude Managed Agents, is now a union with one type per built-in tool. In Python, TypeScript and Ruby, dicts or hashes containing just `name`, `enabled` and `permission_policy` work unchanged. In Go, Java, C# and PHP, `configs` is the union itself, so each entry has to be built from its per-tool type, such as `BetaManagedAgentsWebFetchToolConfigParams` for `web_fetch`. Code written against an SDK version where all tools shared one config type must update how it constructs entries.

A Python dict like this stays as it is:

```python
{"name": "bash", "enabled": True, "permission_policy": {"type": "always_ask"}}
```